Sofia leads engineering for a language-practice platform whose video rooms run on Zoom Video SDK. Her team already has login credentials from an earlier Zoom Meetings integration, and she asks whether they can be reused for live media and how much streaming code needs rewriting. The zoom-rtms skill in the partner-built Zoom plugin (anthropics/knowledge-work-plugins) addresses both questions.

The credentials differ. According to the skill, Zoom Realtime Media Streams (RTMS) for Zoom Video SDK requires a Video SDK App with an SDK Key and Secret, not an OAuth Client ID and Secret. Its setup steps are to go to marketplace.zoom.us, select Develop and Build App, choose Video SDK App, and use the SDK Key and SDK Secret.

The streaming side matches what her team knows. Once connected, the skill says, the protocol is identical to the one used for meetings.